Under rootless Docker, `127.0.0.1` inside a host-networked container is RootlessKit's loopback, not the host's. This breaks NVIDIA OpenShell sandboxes, because every sandbox's supervisor container relies on host networking to dial the gateway at that address. A passing `openshell doctor check` does not rule the problem out. In the `openshell/` demo of anthropics/claude-quickstarts, the symptom appears roughly 15s after `(creating)`, when the session launcher `on-work.sh` exits with status 1, reporting `failed to connect to OpenShell server` and `ControlSupervisorStartFailed`.